**Getting consistent formatting and reliable edge-case handling**

Some tasks depend on Claude returning consistent, well-formatted output, and others depend on difficult edge cases being dealt with reliably. Either requirement is a strong reason to put sample inputs and their ideal outputs into the prompt. The prompt engineering tools that serve these two needs are called one-shot and multi-shot prompting.